**Screenshot resizing and screenshot pruning in claude-quickstarts computer-use-best-practices: one module or two?**

Two. `computer_use/image.py` provides `target_image_size`, JPEG encoding and a size sanity check. It ports the API's reference resize, so the model sees exactly the pixels you send and click coordinates stay accurate.

`computer_use/formatters.py` implements cache-aware screenshot pruning, which replaces older screenshots with a placeholder to bound the image history. It has two strategies, interval and simple. The interval strategy is the default, and it keeps the request prefix identical for a run of consecutive turns so that prompt caching keeps hitting. The simple strategy is there to show the cache-hostile behaviour for comparison. The choice is made through `cfg.image_prune_strategy`, where `"none"` disables pruning entirely.